**ListCollaborators and AddCollaborators**

`ListCollaborators` and `AddCollaborators` are operations under the Collaborator tag of the Zoom Docs API. Both use the path `/docs/files/{fileId}/collaborators`, where `fileId` identifies the file. `ListCollaborators` is the GET operation and lists the collaborators of a file, while `AddCollaborators` is the POST operation and adds collaborators for a file. The Zoom plugin's Zoom Docs reference in Anthropic's knowledge-work-plugins repository records them as follows:

```
GET  /docs/files/{fileId}/collaborators   ListCollaborators
POST /docs/files/{fileId}/collaborators   AddCollaborators
```